**Q: Metrics for self-hosted Claude Managed Agents were localhost-only on my laptop. Will they stay private once we move to Kubernetes?**

Don't count on it. The Prometheus endpoint takes no credential, so its exposure comes down to where it listens. On your laptop you probably used this setting with no address:

```
OTEL_METRICS_EXPORTER=prometheus
```

That binds the default `localhost:9464`, reachable only from the same machine. Turning the endpoint on through the server Helm chart behaves differently: every server pod listens on port 9464, and anything with a route to a pod's address can reach it. A NetworkPolicy that blocks that traffic is what closes the gap.